**Worked example: placing instructions for a shopper who wants to make a return**

This hypothetical applies the rules in Anthropic's commerce agents guide (September 2, 2026) to a retail team that starts from the shopping agent in Anthropic's `anthropics/commerce-agents` reference implementation.

*Starting layout.* That agent keeps grounding, cart and checkout semantics, presentation rules and product search in its system prompt. Everything else is covered by five skills, meaning instruction sets loaded on demand: `search-discovery`, `purchase-research`, `planning-goals`, `customer-care` and `memory-personalization`.

*Step 1: Decide whether returns need their own subagent.* The guide uses returns to show that commerce domains rarely separate cleanly. A returns flow might need the order history, the current cart and the product catalog. With one subagent per domain, the team would either duplicate access to those systems everywhere or hand off mid-task, so it keeps the work in the main agent.

*Step 2: Check what the prompt already supplies.* Suppose the shopper asks for a replacement item. Product search is in the prompt, where the guide places it because nearly every session touches it, so no skill load is required to begin searching. The retailer's brand constraints are there too. The guide says critical instructions always go in the system prompt, a category that also includes safety and legal rules and key user facts such as allergies. Skills are left to carry the long tail of features.

*Step 3: Look for a predictive signal.* Suppose the page the shopper arrived from tells the team that `customer-care` will be needed. Anthropic's recommendation for a skill that is predictable from an existing signal is to inject it from the harness before the first model call. The agent then avoids the extra turn it would otherwise spend loading the skill.